**Troubleshooting a move to Claude Haiku 5.5**

*Token counts rose although the prompts did not change.*
This is expected when coming from Claude Haiku 4.5. Claude Haiku 5.5 uses the tokenizer that arrived with Claude Opus 4.7 and is shared by Claude 4.7 and later models. Identical text yields roughly 30 percent more tokens than on Claude Haiku 4.5.

*A document set sized by word count no longer fits.*
Check the conversion rate. Models that predate the current tokenizer fit about 750k words in 1M tokens. On the current one, which Claude Haiku 5.5 uses, 1M tokens corresponds to roughly 555k words or 2.5M Unicode characters.

*Thinking blocks saved under one account do not work under another.*
Thinking blocks are the blocks that Claude Haiku 5.5 produces when it thinks. They work only in the account that produced them or in an account linked to that one. Confirm which account generated the blocks.

*A model ID copied from another platform looks wrong.*
The ID for Claude Haiku 5.5 varies on Amazon Bedrock, so compare it with this list:

- Amazon Bedrock: `anthropic.claude-haiku-5-5`
- Amazon Bedrock (bedrock-runtime): `global.anthropic.claude-haiku-5-5`
- Claude API, Microsoft Foundry, Claude Platform on AWS, and Claude Models on Google Cloud (Google managed or Anthropic managed): `claude-haiku-5-5`

Claude Platform on AWS takes the unprefixed ID, even though the two Bedrock options need a prefix.